YTD Return, the year-to-date change in a stock's price, appears under the Stock Performance group in the appendix of the S&P Global plugin's earnings-preview-beta report template. It is the current price minus the Dec 31 close, divided by the Dec 31 close, and it is shown as a signed percentage. The entry is attributed to S&P Capital IQ with the note "(calculated from daily prices)". Without its hyperlinks, the formula is:

```
(Current $XXX.XX - Dec 31 Close $XXX.XX) / Dec 31 Close $XXX.XX = X.X%
```